Before writing any code, Diego, the lone IT person at a regional nonprofit, wants a checklist of what he must have in place for Zoom to notify his server about meetings.

The `setup-zoom-webhooks` skill in the partner-built Zoom plugin for Claude (Anthropic's anthropics/knowledge-work-plugins repository) lists three prerequisites for receiving webhooks, which are Zoom events sent over HTTP. The first is a Zoom app with Event Subscriptions enabled. The second is an HTTPS endpoint to receive the webhooks. The third is a webhook secret token for verification, which his handler uses to compute the signature that it compares against each incoming request. If Diego also needs help with authentication, the skill sends him to the plugin's separate `zoom-oauth` skill for OAuth setup.